Smart chat and Smart summaries are Claude-powered features of Asana AI, according to Anthropic's customer story on Asana. Smart chat surfaces insights and recommendations across work and tools so that teams can action work faster. Smart summaries helps users keep up with tasks, projects or portfolios, and provides proactive insights so they stay updated on their most important initiatives.